`events.list` chained with `auto_paging_each` is the Ruby SDK's polling pattern for a Claude Managed Agents session (beta). The full call is `client.beta.sessions.events.list(session.id)`, and the block given to `auto_paging_each` runs for each event while the SDK handles paging automatically. Inside the block, `event.type` says what kind of event it is and `event.id` identifies it.

```ruby
client.beta.sessions.events.list(session.id).auto_paging_each do |event|
  puts "#{event.type}: #{event.id}"
end
```